`$ANTHROPIC_BASE_URL/v1/agents/{agent_id}/pause` is the address that pauses an agent on your self-hosted Claude Managed Agents server. Call it with `POST` over plain HTTP, because the SDK and the `ant` CLI have no pause method. Here `x-api-key` holds the server API key:

```bash
curl "$ANTHROPIC_BASE_URL/v1/agents/agent_local_011CYm1BLqPXpQRk5khsSXrs/pause" \
  -sS \
  --fail-with-body \
  -X POST \
  -H "x-api-key: $ANTHROPIC_API_KEY" \
  -H "anthropic-version: 2026-10-21" \
  -H "anthropic-beta: managed-agents-2026-04-01"
```

Replace the ID with your agent's. The call ends the sandboxes of the agent's sessions, including idle ones, and a later unpause doesn't recover files stored outside a `/workspace` volume.